**Trying the beta thinking controls from a Python script**

A quick way to try dropping invalid thinking on Claude Opus 5.6 is a one-message script. Expect a reported count of zero: with no previous assistant turn, no thinking block exists that could fail the prefix check against changed content. In the Python SDK, the call is `client.beta.messages.create`, with the header in `betas` and the setting under `block_binding`.

```python
client = anthropic.Anthropic()

response = client.beta.messages.create(
    model="claude-opus-5-6",
    max_tokens=16000,
    thinking={
        "type": "adaptive",
        "block_binding": {"prefix_mismatch_behavior": "drop_block"},
    },
    messages=[{"role": "user", "content": "What is 17 squared?"}],
    betas=["thinking-binding-controls-2026-08-01"],
)

for block in response.content:
    if block.type == "text":
        print(block.text)

print(f"Input transformations: {len(response.input_transformations or [])}")
```